Corrections from readers, each written into the prompt as an explicit rule, are what made one automated marketing briefing at Anthropic useful. One such rule, never invent a URL, was added after Claude composed a plausible-looking link for an event that had none listed. Field marketer Adam Ward, who built the weekly digest for sales reps with Claude Code, credited this feedback process in an article dated August 24, 2026, and recommended it to others.